Picture a machine with several Anthropic configuration profiles (named files of settings for the Claude SDK and `ant` CLI) where nobody has said which one to use. The name then resolves to `default`. Writing a name into the one-line file `<config_dir>/active_config` outranks that fallback, and setting the `ANTHROPIC_PROFILE` environment variable outranks the file. The name that comes out of this three-step order identifies the active profile.